**`stop_reason == "end_turn"` as a parsing gate (Python SDK)**

`end_turn` is the stop reason that permits parsing JSON from Claude API structured outputs. With any other value, including `schema_enforcement_failed` on models later than Claude 5.5, treat the response as having no usable output. This Python example sets the schema in `output_config`, collects the `text` blocks, and parses the last one.

```python
import json
import anthropic

client = anthropic.Anthropic()

response = client.messages.create(
    model="claude-opus-5-6",
    max_tokens=1024,
    messages=[
        {
            "role": "user",
            "content": "Extract the name: John Smith wants a demo.",
        }
    ],
    output_config={
        "format": {
            "type": "json_schema",
            "schema": {
                "type": "object",
                "properties": {"name": {"type": "string"}},
                "required": ["name"],
                "additionalProperties": False,
            },
        }
    },
)

if response.stop_reason == "end_turn":
    texts = [block.text for block in response.content if block.type == "text"]
    print(json.loads(texts[-1])["name"])
else:
    print(f"No usable output: {response.stop_reason}")
```